The single agent loop is the design that Diane Sarkis's October 22, 2026 Anthropic article, "Building agents: When to fold subagents into your main agent loop," suggests teams work toward. One model with one context window runs an open-ended tool loop, and the harness around it sets the limits: turn and cost budgets, and write gates. On each turn the model emits a batch of tool calls, the harness runs them in parallel, and raw results return to that same model, which chooses another batch, a question to the user, or an answer. The loop ends on an answer or a spent budget, optionally followed by a goal or verifier check.